A controller once saw a quote go out that ignored the payment condition a customer had written in the email. He asks where such conditions are captured and what happens when a customer states none.

The intake form of the claude-for-manufacturing plugin has four commercial-term fields: `payment`, `freight`, `packaging` and `liability`. Each is recorded as the customer stated it, at the inquiry level rather than per line. They are on the form because a stated term that never lands there is how it disappears between intake and the quote.

A term the customer never stated is null, which is different from an empty string, and it goes in the missing register, the form's list of fields that were never stated. When a customer's term clashes with the plant's standard, it is flagged. It is not silently accepted.